Per-message effort is a Claude Platform feature that changes the effort level, the control for token spending, partway through a conversation. It uses a per-message `output_config` and preserves the prompt cache. Models that support it include Claude Fable 5.2, Claude Mythos 5.2 and Claude Opus 5.6. Availability is limited to the platforms that support the feature.